**Q: Smallest Claude model: what jobs suit it?**

High-volume work whose outputs you can check. In Anthropic's published runs, the smallest Claude model answered knowledge questions at a fraction of the cost per question of the model one tier below Claude Fable 5.1, but its accuracy was markedly lower. That tradeoff is workable when a test, checker or validator can flag the wrong answers.

Long agentic loops, where a model works through many steps toward one goal, are not a fit for it. On the Claude API, a cheap model that fails still bills its tokens, then the retry, then whatever the failure costs downstream. Judge it by cost per completed task on your own traffic, not by its per-token price.